The Zoom plugin's "Usage Reporting & Analytics" guide, part of a partner-built Claude plugin in Anthropic's knowledge-work-plugins repository, names two prerequisites for Zoom's reporting APIs: an admin or owner account, and the `report:read` scope. Its example requests authenticate by sending an access token in an `Authorization: Bearer {accessToken}` header, as in this quick-start call for a meeting's participants:

```bash
curl -X GET "https://api.zoom.us/v2/report/meetings/{meetingId}/participants" \
  -H "Authorization: Bearer {accessToken}"
```